**`/auto-mode-setup` in Claude Code**

`/auto-mode-setup` drafts `autoMode.environment` entries based on your project and your recent sessions. You then review the draft and save it to your user settings. The required Claude Code version depends on how you access the product:

- Pro, Max, Ultra or Team plan: v2.1.228 or later, or v2.1.233 or later on native Windows.
- Enterprise plan or a Claude Console API key: v2.1.283 or later.